A company lawyer has just installed a litigation assistant and wants it to triage disputes the way her legal department already thinks about risk. She isn't sure where to begin. In the litigation-legal plugin from Anthropic's GitHub repository anthropics/claude-for-legal, the starting point is the `cold-start-interview` skill, which she runs like this:

```
/cold-start-interview
```

This is the plugin's setup interview. It captures her risk calibration, her dispute landscape and her house style, and it writes the answers into the practice profile, a file named CLAUDE.md. The skill is meant for three occasions: a fresh install like hers, setting up or redoing the practice profile, and re-checking which integrations are available. Since she has a fresh install with no profile yet, the interview starts from the beginning.